**`cache_creation` and `server_tool_use` in Messages Usage API results**

`cache_creation` is an object, not a single number, in each result from the Messages Usage API of the Usage & Cost Admin API. It holds `ephemeral_1h_input_tokens` and `ephemeral_5m_input_tokens`, and their sum is the total of cache creation tokens. `server_tool_use` is also an object, and its `web_search_requests` field gives the web search count. In Python, for one `result` entry:

```python
cache_creation = result.get("cache_creation", {})
created = cache_creation.get(
    "ephemeral_1h_input_tokens", 0
) + cache_creation.get("ephemeral_5m_input_tokens", 0)
server_tools = result.get("server_tool_use", {})
searches = server_tools.get("web_search_requests", 0)
```